**I blanked out `otlpContentCapture` so that nothing gets captured, yet prompts still show up in our telemetry from Cowork. Why?**

Claude Desktop reads an empty string as if the key weren't set. Cowork monitoring sends events to the OpenTelemetry collector that your organization sets up, and without `otlpContentCapture` those events can include prompt text, model responses and tool inputs. Write the two characters `[]` instead, and the events carry metadata only. In a macOS configuration profile, that looks like this:

```xml
<key>otlpContentCapture</key>
<string>[]</string>
```

On Windows, the registry value is `"otlpContentCapture"="[]"`. The key belongs to the Claude Desktop policy that your device management tool installs, and Anthropic's sample for Cowork (local mode) under the HIPAA configuration on Claude Enterprise uses `[]`.